Lena manages a small restaurant and expects her month-end files to show what each cook earned, so she can review hourly rates at the same time. She will not find that there.

The month-end-prep skill in Anthropic's Small Business plugin sets this rule for its payroll cross-check: "Totals only, never people." The close packet, meaning the workbook and one-page PDF exported at the end of the close, carries the month's payroll totals and the count of runs. No employee name, rate or per-person amount leaves the payroll connector, whether that is Gusto or QuickBooks Payroll.

The skill's stated reason is that such detail is payroll data, and the `payroll-prep` skill is where it belongs. Lena's packet will show her month's totals and how many runs there were, while per-person figures belong in `payroll-prep`.